**Delete External Storage on `draining` storage (Claude API)**

Delete External Storage, the Claude API endpoint `DELETE /v1/organizations/external_storage/{external_storage_id}`, returns a 400 on storage whose status is `draining`. External Storage is a bucket registered from the organization's own cloud account. That 400 can mean the delete started a removal that can't be undone. To check, get the storage:

```
GET /v1/organizations/external_storage/{external_storage_id}
```

If `status.removal_started` is true, delete the storage again later to finish.